Customers of a wedding-seating planner used to get an email the moment the agent finished arranging their tables. The email job ran when the agent service called the app's URL. Since the switch to a self-hosted Claude Managed Agents server, the seating charts are still produced, but no email goes out and the URL is never called.

The job depended on webhook notifications, a hosted feature. A self-hosted server sends no webhooks, so code that waits for one never runs.

The app should follow each session on the event stream, which matches the hosted service's stream and works with the same SDK, and trigger the email from the events that it reads there. Workers need the same change in thinking: they poll for work and aren't notified by a webhook.